Footage from several cameras (multicam) has to be lined up, separately recorded sound has to be dealt with, and the primary footage (A-roll) and supporting shots (B-roll) have to be logged. One listing in the Claude marketplace claims its plugin covers all three tasks, describing multicam as "Synced," separate audio as "Handled," and A-roll and B-roll as "Logged." The plugin making those claims is Eddie AI.